**Does using local copies for SSH sessions need configuration in Claude Desktop on 3P?**

An administrator preparing SSH remote sessions on a restricted network might look for an option that tells Claude Desktop on third-party (3P) to use local copies of the remote server and the Claude Code engine. None is needed. Once the app has been installed from the offline installer, it takes both programs from its own package automatically whenever it sets up a Linux host. Hosts on macOS or Windows are the exception, because the installer doesn't include programs for them.